A travel itinerary builder sends declined requests to different models depending on the customer's subscription tier. Its developer has read that the API can retry refusals by itself and asks whether to switch.

That feature is server-side fallback, in beta on the Claude Messages API, and it is one of three approaches. When the app's own logic determines the model, as the tier rule does here, the recommended approach is for the app to retry the refused request on another model itself.

The other alternative is client-side fallback. It fits when the developer wants the SDK to perform the retry, or when server-side fallback isn't available for the model or platform in use. A request can't combine the `fallbacks` field with the client-side fallback middleware.

Server-side fallback remains the fit when one request should yield an answer with no retry code in the app.